**Timeline of a survey build in the Claude Code Migration Kit**

This sequence follows `prompts/05-survey-build.md`, the Step 4 prompt in Anthropic's Claude Code Migration Kit for language migrations with Claude Code.

**At the start.** Working in a workflow, Claude runs a single scripted survey build: the command filled in for `[build command]`, over everything, once.

**Once the diagnostics arrive.** Claude turns them into a machine queue, a TSV whose columns are file, module, error code and message. The queue is cut into module slices and sorted leaves-to-root according to the dependency map. Nobody uses judgment to work out a different list, because the error list is itself the queue.

**As fixes are written.** Each one goes to adversarial review on the same terms as Step 3. Contexts stay separate, and a finding has to cite a rule or a source line. According to the prompt, this doubles what each slice costs, yet when Run 1 skipped the per-file review pass entirely, the very failure class it catches made it through to the compiler.

**If a pattern recurs.** Repeated errors of one kind count against the rulebook instead of becoming N separate hand-fixes. Claude queues the amendment for the human and proposes regenerating the slice affected by that rule.

**At the end.** One timestamped line for the step is appended to `migration/cost-log.tsv`. A missing file is created with the header `step\ttimestamp\twall_clock_min\ttokens\tsubagents\tmodel`. The row uses bare tab-separated values with no `key=` prefixes, holding real figures where available and `unknown` otherwise.